**Organization settings > Plugins & skills**

**Organization settings > Plugins & skills** on claude.ai is where a Team or Enterprise organization sets up the rollout of its own plugin to members' accounts. The organization first adds the repository that holds the plugin, then sets an availability for each plugin, such as **Installed by default** or **Required**. If the organization settings list **Policy** as its own page, both steps are done from **Plugins** instead.